**Do vaults in Claude Managed Agents fall under zero data retention? And do session transcripts get cleared automatically when the agent finishes?**

Generally no on the first question, and no on the second. Vaults, the beta Claude Managed Agents feature that holds end users' third-party credentials, are not eligible for zero data retention (ZDR). One exception exists: self-hosted Managed Agents under Legacy ZDR.

Transcripts are not cleared just because the agent has finished its work. A Managed Agents session is a stateful resource, and its transcript persists until you delete it. If you want transcripts removed, the deletion is an action you take yourself, so don't expect them to vanish the way you might under a ZDR arrangement.